Error handling is Pattern 4 in the plugin-dev toolkit's tool-usage reference for Claude Code plugins. If an MCP (Model Context Protocol) tool call fails because of a rate limit, a network problem or something similar, the command waits and retries, up to a maximum of 3 attempts. If it is still failing, it informs the user and suggests checking the configuration. On success it processes the data.

```markdown
Steps:
1. Try to call mcp__plugin_api_server__get_data
2. If error (rate limit, network, etc.):
   - Wait and retry (max 3 attempts)
   - If still failing, inform user
   - Suggest checking configuration
3. On success, process data
```